A recipient who finds a GPL notice on a Program together with a non-permissive term outside the six allowed kinds of supplementary terms may remove that term. Material from another license document containing such a term can still be added to a covered work, if that document permits relicensing or conveying under the GPL and the term does not survive the relicensing or conveying. Section 7 of the GNU General Public License v3.0 treats these terms as "further restrictions" within the meaning of section 10. THIRD_PARTY_NOTICES.md in the anthropics/skills repository reproduces the text for FFmpeg 7.0.2.